A solutions architect, Kenji, is writing a technical summary for a client that sells musical instruments and gives online demonstrations. The client asks how sound and picture travel in a browser-based Zoom meeting and which formats are involved.

According to the Meeting SDK web reference in the Zoom plugin for Claude, the Zoom Meeting SDK for Web uses WebRTC for real-time communication. It carries optimizations in three areas: HD video at 720p/1080p, low-latency audio, and adaptive bitrate. Its codec support, meaning the formats used to encode media, covers H.264 for video, VP8 as a fallback, and Opus for audio. Kenji's summary therefore lists WebRTC as the real-time technology, H.264 as the video codec with VP8 behind it, and Opus as the codec that carries the sound of the instruments.